**Getting fallback on a resumable Claude request**

An application that needs fallback on requests with `resumption` enabled should rely on server-side fallback wherever that is offered. Doing it in the SDK through the fallback middleware fails, because any request that turns on the Resumable Messages beta gets an error from the middleware, which is also incompatible with the SDK's automatic resuming. A paused turn spans several requests. Under automatic resuming, server-side fallback covers the opening request of that turn, and the resuming requests that follow it can't fall back.